Claude for macOS and Windows, Anthropic's desktop apps, can connect Claude Cowork and Claude Code to maker devices over BLE (Bluetooth Low Energy). Developers and makers can use this link to build hardware that displays permission prompts, recent messages and other interactions. The BLE API works only while the desktop apps are in developer mode. It is intended for makers and developers, and it isn't an officially supported product feature.